**Q: Can I pull our past Claude token usage and spend programmatically? I've been reading numbers off the Console dashboards by hand.**

Yes, the Usage and Cost Analytics API (in beta) does this. It reports your organization's historical token usage and cost, split by whichever dimensions you pick. A dimension is an attribute that you slice the data by: model, workspace, API key, or the user or service account behind each request, among others.

For a Claude Console organization, the numbers will feel familiar, because the data is similar to what the Console's Usage and Cost pages display. You can have a script fetch it in place of copying figures from those two pages.